"Quick Probes" is step 6 of the Zoom plugin's Probe SDK runbook, a set of four checks on a Zoom Probe SDK integration:

- The permissions prompt appears and resolves as expected.
- The devices list includes the expected microphone, speaker and camera.
- The video diagnostic renders to the selected target.
- The network diagnostic emits stats and a final report.

The runbook is a file of the partner-built Zoom plugin in Anthropic's knowledge-work-plugins repository.